**Cleaning up copied marketplaces so a group gets the full shared list**

When a Claude Desktop 3P group should receive every organization-wide plugin marketplace but its permission policy holds copies of them, a one-time fix in the Enterprise Admin Console is enough. The copies matter because a marketplace present in both lists reaches the group with the settings from the policy, so only one that needs group-specific settings is worth keeping. Tick the **Also include the organization’s marketplaces** checkbox, delete the other copies from the policy, and finish with **Save changes**.